# A conversation about building a security agent with Claude, April 2026

Two engineers on a defensive security team talked on April 10, 2026, about running Claude as an autonomous agent.

**Priya:** I read that Claude Mythos Preview is meant for our kind of work. Can we plan around it?

**Tomas:** Only with an invitation. Anthropic announced it on April 7 as part of Project Glasswing. It is a gated research preview for defensive cybersecurity work, and access is invitation-only.

**Priya:** Then set the model question aside. I don't want to build our own harness, meaning the system that runs the agent.

**Tomas:** Claude Managed Agents launched in beta on April 8 for that purpose. It is a fully managed agent harness that comes with secure sandboxing and built-in tools, and it streams through server-sent events.

**Priya:** How do we drive it?

**Tomas:** Through the API. We create agents, configure containers and run sessions there. All of its endpoints require the beta header `managed-agents-2026-04-01`, so our client has to send it on every Managed Agents call, including the setup calls.

**Priya:** I would like our setup in files that we can review, rather than in one person's shell history.

**Tomas:** Look at the `ant` CLI, which also launched on April 8. It is Anthropic's command-line client for the Claude API, and it supports versioning API resources in YAML files.

**Priya:** Half the team works in Claude Code all day.

**Tomas:** The `ant` CLI has native integration with Claude Code, and it was released to make interaction with the Claude API faster. I'll install it while you draft our first agent.